Only the documentation area of the company site is useful to Claude's sessions, so Owen, a technical writer with admin duties, wants to open that part alone. The field for this is `match.path_patterns` on a Bundle Domain, the network rule of a Claude Tag Bundle, created through the beta Claude API endpoint Create Bundle Domain. It is optional and takes RE2 regular expressions for the paths. Its default is null, which covers all paths on the matched hosts.

A pattern may match at any position in the path, so a bare `/docs` would also fit `/archive/docs-old`. Owen anchors his pattern at the start and requires a slash or the end of the path after it:

```json
{
  "action": {"type": "allow"},
  "match": {
    "hosts": ["example.com"],
    "path_patterns": ["^/docs(/|$)"]
  }
}
```